Twenty latent dimensions, 200 training epochs for the reference model and 500 for the spatial model are the defaults (`n_latent`, `max_epochs_ref`, `max_epochs_spatial`) when the Bio-Research plugin's scvi-tools skill, in anthropics/knowledge-work-plugins, runs DestVI cell type deconvolution in one call. The caller supplies spatial data and an annotated single-cell reference, `adata_ref`, whose `obs` label column is given by `cell_type_key`, `"cell_type"` by default. The function wrapping the whole pipeline is `deconvolve_spatial`, and below `adata_sc` serves as the reference.

```python
adata_spatial, ref_model, spatial_model = deconvolve_spatial(
    adata_spatial,
    adata_sc,
    cell_type_key="cell_type"
)
```